**Billing stopped right after asking a customer for more scopes**

You asked a linked customer to add `offline_access`, the code exchange hit a server error, and now Claude API requests billed to their Claude organization are turned away. The old connection might have ended before the failure, and refusals continue until an exchange completes successfully. Send the customer back to approve the new scopes. An `invalid_grant` reply to that attempt means you unlink them and they link again. This is how Linked billing (beta, Claude Platform) recovers from a 5xx on a scope-change exchange.